One to two hours a day per advisor on CRM data input, followed by two to three hours a day per operations team member entering the same information into the custodial platform: that is the workload reported by Dodds Wealth, a customer of the Claude-powered wealth management platform Nevis. The figures were given by the firm's President and Financial Advisor, Michael Dodds, who said Nevis is fixing the problem and called it a strategic step for the firm's growth.